**Casual UGC, three segments. Same framing throughout, or vary it?**

Same framing. For documentary or casual UGC multi-segment videos, the QuickDesign skill in anthropics/claude-plugins-community defaults to one shared framing, and cardinal rule #10 in its SKILL.md says not to change camera angle or distance between segments unless the user explicitly asks. The default looks like this:

```
Seg 1 first frame: "Medium shot framing chest-up, eye-level"
Seg 2 first frame: "Medium shot framing chest-up, eye-level"  (same as Seg 1)
Seg 3 first frame: "Medium shot framing chest-up, eye-level"  (same as Seg 1)
```

QuickDesign's reasoning is that a street interview, a kitchen demo or a founder POV reads as one camera point, where the gesture or the line makes the cut, not the angle.